**Decision guide: what to do when a flaw or an intruder appears**

This guide applies advice from Michael Moore, Anthropic's Cybersecurity Lead, in "Seven security projects for defenders to start now."

**Is there a patch, and is the flaw critical and on an internet-facing system?** Anthropic recommends patching within 24 hours of the patch's release.

**Is it another vulnerability that is exploited or reachable?** Patch within days. In either case, check whether a configuration or security posture change would mitigate it, which is sometimes enough on its own.

**Is there no patch at all?** Use a mitigation chosen in advance that can be applied within hours, such as restricting access, disabling a feature, or taking the system offline. The need is real: VulnCheck found that nearly 29% of the vulnerabilities first known to be exploited in 2025 were under attack on or before the day their CVE was published. Vendors' answers on how fast they ship fixes belong in their contracts.

**Is fear of an outage holding the patch back?** Invest in automated tests, canary deployments, and fast rollback. Once a bad patch is cheap to catch and undo, agents can confidently be allowed to ship more patches.

**Is the ticket closed?** That does not show the vulnerability is gone. Verify the fix on the running system.

**Does an active intrusion need containing?** Follow a documented split into three tiers:
- Some actions run automatically. Revoking a session or isolating a laptop is easy to reverse, which makes either a good candidate.
- Some actions the on-call responder can take alone.
- Some actions need escalation. Shutting down a revenue system is a business decision that should be made before the incident, with the thresholds recorded.

People still own the major containment calls, disclosure, and what customers are told.